A single trace that holds both the SDK's view and the API's view of a Claude request comes from enabling two things at once: SDK tracing, which the Anthropic SDK performs, and API tracing, which the Claude API performs. Each is a form of OpenTelemetry tracing on Claude Platform and can also be set up alone. With the pair in place, a request's SDK spans and API spans appear together, where a span means one step in the trace.